**Q: My understanding is that the Canopy board can split its cards into rows by person or by epic. Correct?**

Correct. Those rows are called swimlanes, horizontal groupings of cards, and the Canopy build plan (`prompts/canopy/BUILD_PLAN.md` in Anthropic's archived repository anthropics/riv2025-long-horizon-coding-agent-demo) puts a swimlane toggle in the board header with the options None, Assignee and Epic. Each swimlane is headed by the user or epic name, shows an issue count, and can be collapsed or expanded individually. An "Unassigned" or "No Epic" section is included.

The same header also has an active sprint selector, shown if there are multiple sprints, a filter dropdown (Assignee, Type, Priority, Label), a gear icon for board settings, and a fullscreen toggle.